**Asking Claude Code to evaluate one of your skills**

An ordinary request such as `evaluate my summarize-changes skill with skill-creator` is enough to start testing an existing skill in Claude Code, as long as the skill-creator plugin is installed. From there, you're guided through writing test cases. A test case consists of the prompt, its input files and the behavior you expect. All of it is saved within the skill's own directory, in `evals/evals.json`.